**Last I heard, Claude's memory tool only worked if you called Anthropic directly. We may deploy on Microsoft Foundry. Is that a dead end?**

Microsoft Foundry is supported, and the memory tool isn't limited to the Claude API. The tool, which lets Claude save and read files across conversations, is available through the Messages API on seven platforms:

- Claude API
- Amazon Bedrock
- Amazon Bedrock (bedrock-runtime)
- Claude Platform on AWS
- Claude Models on Google Cloud (Anthropic managed)
- Claude Models on Google Cloud (Google managed)
- Microsoft Foundry

Its status is stable on each of the seven, and it covers all models. The tool is client-side, so your application runs the file operations that Claude requests.